Error code groups in the Claude Tag API (beta, Claude Enterprise organizations only) line up with HTTP statuses. Access errors, such as `api_key_scope_missing`, have status `403`. Settings and channel errors, such as `slack_channel_enabled`, have status `400`, with `environment_not_found` as the exception at `404`. A code that isn't listed should be handled by its status. Two conventions apply to the documented messages: braces mark a part that varies, and "place" means a channel or workspace.